Per-Account Line Items is section 1 of the analyst handoff template in the prospect-intake skill of Anthropic's Claude for Financial Advisors plugin. It repeats one block for every account. A block states the account type/registration, the custodian/provider, the statement/export date and any restrictions, such as in-service withdrawal rules or vesting, or "none noted". A holdings table follows, with this header:

```
| Holding | Shares/Units | Value | Cost Basis | Fees |
|---|---|---|---|---|
```